**`--image-tag-mutability IMMUTABLE` for the Claude apps gateway repository**

`--image-tag-mutability IMMUTABLE` prevents the `<version>` tag pinned at deploy time from being silently re-pointed at a different image later. Anthropic's Claude apps gateway example for AWS, a working example rather than a supported production deployment, passes it when creating the Amazon ECR repository that holds the gateway image, along with `scanOnPush=true`:

```bash
aws ecr create-repository --repository-name claude-gateway \
  --image-tag-mutability IMMUTABLE \
  --image-scanning-configuration scanOnPush=true
```